Moving a long test run into the background is only one of the jobs involved when Claude uses a slow tool through the Messages API. The program also has to reply when Claude calls the `wait` tool, deliver the tool's result late, once it is ready, and end any call that the program itself stops. Code that covers all four of these jobs is a complete async tool loop. It talks to the Messages API directly and depends on a Claude model with async tool support.